# Worked Example: A Stop Button in an MCP Client over stdio

An application talks to a Model Context Protocol (MCP) server over the stdio transport, following specification version 2026-07-28. It has sent a request with ID `"123"`, the server is working, and the user presses Stop.

**Step 1: the client sends the signal.** On stdio there is no per-request stream that could be closed, so the client MUST send a `notifications/cancelled` notification referencing the request ID. It includes the optional `reason`, a string meant for logging or display.

```json
{
  "jsonrpc": "2.0",
  "method": "notifications/cancelled",
  "params": {
    "requestId": "123",
    "reason": "User requested cancellation"
  }
}
```

**Step 2: the interface and logs update.** Application UIs SHOULD indicate when cancellation is requested, so the app marks the request as being cancelled. Client and server SHOULD both log the reason for debugging, so "User requested cancellation" is recorded on each side.

**Step 3a: the notification arrives in time.** The server SHOULD stop processing request `"123"`, free the resources tied to it, and refrain from responding. The client hears nothing more about it.

**Step 3b: the notification arrives late.** Latency can delay a cancellation until processing has completed, or until the response is already on its way. The app then receives a response for `"123"` after the user pressed Stop. It SHOULD ignore that response. Both parties MUST cope gracefully with this race, so the app is written to expect either outcome.